**Worked example: one account through the `generate-account-plan` command**

Suppose a sales rep runs `generate-account-plan`, from the partner-built Common Room plugin in Anthropic's anthropics/knowledge-work-plugins repository, on a customer account. Spark, one of the plugin's research sources, is unavailable in this case, and the rep's company context is available (see `references/my-company-context.md`).

The command has Claude use Spark persona data to classify contacts when that data exists. Without it, the instruction is to infer each contact's role from engagement patterns and activity recency. One contact in this account has no activity data either, so that person is classified as Unknown.

Engagement analysis comes next. Claude is told to pull all of the organization's activity for the last 90 days, capped at 50 activities, and to work out three things: whether engagement is growing, stable or declining, which contacts are the most active, and what channels they use.

Because company context is available, the synthesis step calls for tailoring the executive summary, opportunities and action items to the rep's product and ICP (ideal customer profile).

The plan opens with an Executive Summary of 3-4 sentences on relationship status, key opportunity, primary risk and recommended priority. Beneath it, the Account Overview table has rows for Industry, Size, Domain, CRM Owner, Opp Stage, ARR and Scores.

Toward the end of the plan, each opportunity must be signal-backed and carry a specific next step, and each risk must be signal-backed and carry a mitigation. The prioritized action items follow this pattern:

```
1. [Specific action] — [Owner suggestion] — [Timeline]
```